"I can see who got in, but where are the file operations?" asks a developer whose museum audio-guide generator runs on the Claude API. He is reading AWS CloudTrail for the Amazon S3 bucket that he selected as storage for Enterprise Frontier Safeguards (EFS, in beta), hoping for a record of objects being written and removed. The check that he ran covers a narrower question. `AssumeRole` calls in CloudTrail **Event history**, viewed in `us-east-2` whatever the bucket's region, show who assumes the IAM roles that the EFS setup created. Each should come from the Anthropic AWS account in his setup file, which is `804820989669` in the files from the Claude Console. Logging reads, writes, and deletes of objects in the bucket is an additional thing to set up, on top of that role check.